A mobile game developer spends most of her working day in the Code tab of Claude Desktop and has grown tired of looking at the same still window for hours. She wonders whether anyone offers moving backgrounds for the app, the way people swap wallpapers on a phone.

Backdrop is a plugin in the Claude marketplace that does this. It is made by BasaltLabs, and it offers an open gallery of animated backgrounds for Claude Desktop. She can browse the gallery, pick a background, and paste its command, after which the animation moves behind her chat in the Code tab. The plugin's marketplace page has an "Add to Claude" button and lists BasaltLabs as the maker, with the developer tier Verified.